**`set_reminder` is a placeholder**

`set_reminder` is one of three Python tool functions given to Claude in the reminder example of the Claude Academy course on Claude with Google Cloud's Vertex AI. It is only a simple placeholder: it prints the timestamp and the content as confirmation, and it does not actually set a system reminder. In the course's test run it printed "Setting the following reminder for 2050-06-27T00:00:00: Doctor's appointment".